`POST /v1/organizations/spend_limits`, the Spend Limits API endpoint for setting a limit in a Claude Enterprise organization, accepts a single scope type: `scope.type: "user"`. The `scope` field says whom a limit applies to, so the endpoint writes overrides for individual members only. Seat-tier, group, and organization-level default limits are configured in claude.ai settings. An accepted scope looks like this:

```json
{ "type": "user", "user_id": "user_01AbCdEfGh" }
```

The API is limited to Claude Enterprise organizations, and this endpoint needs an Enterprise Admin API key with `write:spend_limits`.